**Who owns earn-out milestones after closing**

Finance owns every earn-out milestone, and legal's job is limited to following the date. Each milestone is recorded with when it is measured and when it is paid:

```yaml
measurement_date: "[YYYY-MM-DD]"
payment_date: "[YYYY-MM-DD]"
owner: "finance"   # always finance — legal tracks date only
```

Alongside the milestones sit three other dates from the purchase agreement: the deadline for Required Consents, the day rep survival expires and the escrow release. All of them are held under `pa_dates` in the post-closing tracker of `integration-management`, a skill in the corporate-legal plugin of Anthropic's claude-for-legal repository.